A game studio opens a new Claude workspace for each title and retires it after launch. Tomás, the studio's build engineer, wants his Rust provisioning script to hook each new workspace up to the place where telemetry goes, and to unhook it later.

In the Anthropic Rust SDK, both steps belong to the beta resource `client.beta().organization().telemetry_destinations().workspaces()`, which manages a telemetry destination's workspaces. The two methods share one path and differ in HTTP verb.

To attach a workspace, Tomás calls `add(WorkspaceAddParams)`. It sends `POST /v1/organizations/telemetry_destinations/{destination_id}/workspaces/{workspace_id}`, and the awaited result is a `BetaTelemetryDestinationWorkspace`.

To detach it, he calls `remove(WorkspaceRemoveParams)`. It sends `DELETE /v1/organizations/telemetry_destinations/{destination_id}/workspaces/{workspace_id}` and yields a `BetaDeletedTelemetryDestinationWorkspace`. The methods are named `add` and `remove`, so his script should not look for `create` or `delete` here.